Data scientists at an energy firm keep messaging Rafael, their Claude Enterprise admin, because they run out of spend halfway through the month. He has only these complaints to go on and no picture of how common the problem is.

User-level spend caps, which limit consumption for individual accounts, can be set differently for power users such as engineers, data scientists, and researchers. Rafael can give them higher or uncapped individual limits. He should offset the extra room by making sure they use the right Claude model for each task, for example Claude Haiku for simple lookups and Claude Opus for complex multi-step work.

For the wider picture, he should check Time at limit on the Usage page monthly, which shows how often members are reaching their limits. The same review should cover users who consume very little, since they may not be activated yet.